**CloudFormation stack deletion for an EFS bucket, and its limit**

Deleting the CloudFormation stack removes Anthropic's access to an Amazon S3 bucket used with Enterprise Frontier Safeguards (EFS, beta on Claude Platform) while keeping the bucket and its key. Your deploy command contains the stack's name: `anthropic-storage-<RoleDigest>`, or `anthropic-storage-<organization ID>` when the setup has fixed role names. A redeploy doesn't undo it. Deploying the template again doesn't restore Anthropic's access, so contact your Anthropic account team before selecting that bucket for a workspace again.